# Reading an MCP server's name, message and mode in a hook (TypeScript Agent SDK)

A hook input that pairs the name of an MCP (Model Context Protocol) server with a `message` string comes from the `Elicitation` event of the TypeScript Agent SDK. Only `mcp_server_name` and `message` are guaranteed among its own data fields. Code has to allow for `mode` (`"form"` or `"url"`), `url`, `elicitation_id` and `requested_schema` (`Record<string, unknown>`) being undefined. The type with `hook_event_name: "Elicitation"` is named `ElicitationHookInput`.

```typescript
function show(input: ElicitationHookInput) {
  console.log(input.mcp_server_name, input.message);
  if (input.mode === "url") console.log(input.url);
}
```